# Briefing: what an export of Claude Office add-in data does and does not provide

**Subject.** The claude-for-msft-365-install plugin ships two scripts, `export-addin-data.sh` for macOS and `export-addin-data.ps1` for Windows, that copy the Claude Office add-in's chat history, skills, MCP registrations, memory and settings out of the user's local browser storage.

**Export is one-way by design.** The scripts intentionally have no function for putting data back. The plugin's export-data guide gives two reasons: writing into Office's storage could damage a setup that is working, and the correct response depends on why the data went missing in the first place.

**The export is the user's own copy.** It should be kept in case the data on the device is lost. There are limits to plan around, however. Anthropic support is unable to restore an export into the add-in, and there are no published steps for loading one back in.

**Completeness can be tested on macOS.** There the stores are SQLite files, so the same query can be run against the copy and the original:

```bash
sqlite3 <path>/IndexedDB.sqlite3 'SELECT sum(length(value)) FROM Records;'
```

Equal totals show that the copy is whole.

**One error is expected and harmless.** Anyone who tries `SELECT count(*)` or `PRAGMA integrity_check` on these macOS files will get `no such collation sequence: IDBKEY`. The collation is one that WebKit registers at runtime, something the `sqlite3` CLI cannot do. Since the original file fails in the same way, the error says nothing about the exported copy and is not evidence of corruption.